An empty folder is itself a result when checking whether contract escalations went out. Suppose a review named approvers and not one `escalation-flagger` draft can be found. The number routed, M, is then set to zero, and each of the N approvers appears in the reconciliation block as not yet routed. This handling of missing drafts is prescribed by `stakeholder-summary`, the commercial-legal plugin skill in Anthropic's claude-for-legal repository that writes review summaries for business readers.